The test inputs and grading that suit a classifier will not fit a summarizer, and an agent loop needs something different again. A single Claude app may contain all three, and finding ten evaluable features in one app is not unusual. Since every one of them calls for its own inputs and its own grading, they are measured apart from each other, each in a dedicated eval.